**Which kinds of documents did the Messages API pick up alongside citations? I remember they shipped together but not the details.**

They did share a date: January 23, 2025. On that day the Messages API added support for two document types, plain text documents and custom content documents. The same release launched citations in the Claude API, a capability that allows Claude to provide source attribution for information. If you want Claude's answers to point back to where a piece of information came from, citations is the name of the feature to look for, and those two names identify the document types that arrived with it.